**Q: Our summarizer grabs the first block of every reply and logs it as Claude's answer. We use MCP servers through the connector on the Claude API. Is that shortcut still sound under `mcp-client-2026-09-15`?**

Not reliably. Under that beta (offered on the Claude API and on Claude Models on Google Cloud (Anthropic managed)), any response for which the API fetched an MCP server's tool list begins with `mcp_tool_listing` blocks, one for each server fetched. On those responses, position zero holds a listing instead of model output. Select by block type when reading, as in this Python over the parsed JSON response:

```python
model_blocks = [b for b in response["content"] if b["type"] != "mcp_tool_listing"]
```

Use the filtered list only for reading. The assistant message you send back should keep its listing blocks as they arrived.